# Version Checklist for Newer `ClaudeAgentOptions` Fields (Python Agent SDK)

Compare your installed `claude-agent-sdk` version with these minimums before relying on a field.

- **0.2.129: validation of `skills`.** This option limits the main agent's skills and takes `"all"` or a list of exact names. From this version the SDK raises a `ValueError` for malformed or wildcard-form names before it starts the Claude Code process. Add `"Skill"` to `tools` if you pass `tools` as well.
- **0.2.140: `forward_subagent_text`.** Set it to `True` to get subagent text and thinking blocks in the message stream. Left at `False`, Claude Code omits those blocks for a subagent running in the foreground.
- **0.2.158: `verbatim_prompts`.** It also needs Claude Code v2.1.248 or later, which the bundled CLI covers. Turn it on (the default is `False`) when prompt text includes content the end user didn't type. Each user message is sent with `client_composed` set to `True`, so every prompt is delivered as written, and any `client_composed` value of yours is overwritten. To decide turn by turn, leave it off and set `"client_composed": True` on individual streamed messages.
- **0.2.181: `client_app`.** A string such as `"my-app/1.0.0"` becomes your app's identifier in the User-Agent header.
- **0.2.194: `ask_when_auto_mode_cannot_check`.** Claude Code v2.1.339 or later is required too. With `True`, tool calls reach your `can_use_tool` permission callback instead of being denied when auto mode's safety check isn't available. The default is `False`. Enable it only if a person answers, since allowed calls run unchecked. Some calls are still denied by Claude Code, for example when the check times out, and all of them are denied if the session loads any custom auto mode block rule.